**Q: I'm typing out the `tool_changes` entries of a compaction block and assumed additions and removals share one `tool` type. Can a removal contain a full tool definition?**

No, the two differ. In the beta Messages API, a `compaction` block (a summary replacing earlier messages) reports `tool_changes` under the `compact-2026-09-04` beta. The `tool` field of a `tool_removal` entry is always a reference, in one of three forms:

- `tool_reference`, with `name`
- `mcp_tool_reference`, with `name` and `server_name`
- `mcp_toolset_reference`, with `server_name`

A `tool_addition` entry accepts those same three and also a fourth form, `tool_definition`, which carries the definition by value. Model them as separate unions: three variants for removals and four for additions. Both kinds of entry go back to the API unchanged.